A Slack channel's settings read the same before and after a Claude Tag Bundle is added to it or removed from it, and the same holds for a Slack workspace. The two operations involved are the attach and detach requests of the beta Claude Tag API, which Claude Enterprise organizations alone can use. Both leave channel and workspace settings untouched.